**Notification hook matchers in the claude-automation-recommender skill**

The claude-automation-recommender skill belongs to the claude-code-setup plugin in the GitHub repository anthropics/claude-plugins-official. Its hooks reference lists four matchers for Claude Code Notification hooks: `permission_prompt`, `idle_prompt`, `auth_success` and `elicitation_dialog`. A Notification hook runs when Claude Code sends a notification, and a matcher filters those notifications by type. In a configuration, the value goes in the `matcher` field of an entry under `Notification`:

```json
{
  "hooks": {
    "Notification": [
      {
        "matcher": "permission_prompt",
        "hooks": [
          {
            "type": "command",
            "command": "afplay /System/Library/Sounds/Ping.aiff"
          }
        ]
      }
    ]
  }
}
```